A session in Claude Managed Agents can be started against a particular agent ID and version number, and the contents behind that number do not shift when someone later edits the agent. An edit that changes something, for instance a reworded system prompt sent with `client.Beta.Agents.Update` from the Anthropic Go SDK's beta namespace, creates a new version and leaves the existing one as it was. The property at work is per-version immutability of the agent object.